**Q:** Reviewing a teammate's Python PR for Claude Managed Agents. They generate a fresh UUID for `custom_tool_use_id` and pass the tool output to `content` as a bare string. Both look off to me. Am I right?

**A:** You are right on both counts. In a `user.custom_tool_result` event, the client doesn't make up `custom_tool_use_id`. It copies the `id` of the `agent.custom_tool_use` event that it is answering, a value that looks like `sevt_abc123`. The `content` field takes a list of content blocks, so text output is wrapped in a text block:

```python
result = {
    "type": "user.custom_tool_result",
    "custom_tool_use_id": event.id,  # event.type == "agent.custom_tool_use"
    "content": [{"type": "text", "text": output}],
}
client.beta.sessions.events.send(session_id=session.id, events=[result])
```

Here `event` is the custom tool call read from the session and `output` is the string that the tool produced.